**Q: My upload tool creates a record, so running it twice is bad. How do I block a replay of Claude's second call? My `requestState` is an encrypted blob.**

Mark it as used. In the experimental `io.modelcontextprotocol/files` MCP extension, `requestState` is the string that links the second call to your upload request. If the tool is unsafe to run twice, mark `requestState` as used in one atomic write to storage that all your instances share. Keep the mark until `requestState` expires, and return JSON-RPC error `-32602` if another call used it first.

Because your string holds sealed contents, don't mark the string itself. Another string can decode to the same contents, so seal a random ID inside them and mark that ID.